**`aws:SourceArn` and `aws:SourceAccount` for CMEK on Claude Platform on AWS**

`aws:SourceArn` is a key policy condition to keep for a customer-managed encryption key (CMEK) on Claude Platform on AWS. If the policy doesn't list workspaces, check that this condition matches the workspace's ARN, and don't remove it. If the policy does list workspaces, add the workspace to each list. `aws:SourceAccount` is different: it makes attaching fail, because Anthropic's calls to your key send only the source ARN. Remove it from both service principal statements.